A freelance developer is adding a "Join class" button to a yoga studio's website. Clicking it throws an error saying the meeting has not been set up, although his setup code sits right above the join code.

The Zoom Meeting SDK for Web reports this as "Meeting not initialized" (Error 2). The troubleshooting guide in the Zoom plugin for Claude gives the cause: `join()` was called before `init()` completed. Writing one call on the line after the other does not make the second wait, so the join belongs inside the `success` callback of `ZoomMtg.init`:

```javascript
// WRONG
ZoomMtg.init({ leaveUrl: '...' });
ZoomMtg.join({ ... }); // Too early!

// CORRECT
ZoomMtg.init({
  leaveUrl: '...',
  success: () => {
    ZoomMtg.join({ ... }); // Wait for success callback
  }
});
```

With the join moved into the callback, it runs only after initialization has succeeded.